A message export of a Claude Enterprise chat should not be read as a full record of a cloud session that the chat continued in. It shows Claude's work as `tool_use` and `tool_result` blocks, yet it leaves out files that were never given to the user, a subagent's own connector, web and other tool calls, and any list of attempted network connections. These are the stated limits of Get chat messages in the Compliance API.